**Running a Claude Managed Agents human gate in CI**

In CI, no one is at the keyboard to answer when a Claude Managed Agents agent escalates a case for review. The MongoDB Atlas fraud-review example in the Claude Cookbook replaces the inline approve-or-reject prompt with a deterministic stand-in, the Python function `resolve_human_decision`. It returns whatever the agent recommended, but gives the opposite verdict for IDs in `OVERRIDE_IDS`, seeded with `txn-review-struct`, so the run shows a human disagreeing with the agent. The inline prompt remains the behavior unless you set the example's `AUTO_APPROVE` flag.

```python
if AUTO_APPROVE:
    decision = resolve_human_decision(
        recommended, auto_approve=True, override_ids=OVERRIDE_IDS, txn_id=txn_id
    )
```